**Cleaning up Google Cloud after removing a Claude Tag identity**

*Q: I clicked Remove on our Google Cloud identity in Claude Tag's Cloud roles table, so I think we're done. There's nothing left to do in Google Cloud, is there?*

There is, if you want the trust ended on the Google side as well. Removing the identity in Claude Tag stops Claude from using it within about a minute, but the Google setup is a separate cleanup. Either delete the workload identity provider that accepts Claude's tokens or remove the IAM bindings you granted. If you added VPC Service Controls rules to let the identity through a perimeter, remove the ones that nothing else uses. Note too that a Google credential from an earlier exchange stays valid with Google until it expires.